Two colleagues building a warehouse shift-handover summarizer in Python disagree about monitoring. One wants a single setup at startup that the Claude client picks up with no arguments, and the other wants to hand the setup to the client explicitly.

The Anthropic Python SDK supports both. The setup in question is an OpenTelemetry tracer provider, the object through which spans (records of operations) are produced and exported. The first way registers it and creates a plain client:

```python
from anthropic import Anthropic
from opentelemetry import trace

trace.set_tracer_provider(provider)
client = Anthropic()
```

The second names a specific provider through the `tracer_provider` key of the client's `open_telemetry` option:

```python
client = Anthropic(open_telemetry={"tracer_provider": provider})
```

Registration suits the colleague who wants one startup step, provided it happens before the first call that should be traced. The key suits a client that must use a particular provider.